A greenhouse-automation company's assistant has an in-house tool that opens roof vents, and an engineer had restricted when it may run. After a script fixed a typo in the tool list, the restriction was gone. The script read the tools, copied the few fields it knew about, and sent the list back.

The assistant is an agent in Claude Managed Agents (beta), the vent control is a custom tool, and the restriction is its `permission_policy` (`permissionPolicy` in Java and PHP, `PermissionPolicy` in C# and Go). An update to an agent or to a session must include each custom tool's `permission_policy`. A tool sent without it goes back to `always_allow`, and the `tools` array in an agent update fully replaces the stored one.

The script should carry that field through. Any code that returns tools it read earlier should check the outgoing request and confirm `permission_policy` is still present.